**Q: All I really want at the end is an MP4 and a transcript. I assumed my Zoom bot has to capture raw audio and video and encode them itself. True?**

It doesn't have to. For Zoom-hosted MP4, M4A or transcript files, the Zoom plugin's Meeting SDK Bot (Linux) guide recommends the cloud recording path: create the meeting with `"auto_recording": "cloud"`, receive the `recording.completed` webhook event, and download the files through the recordings APIs.

Raw capture is the other option, and it yields bot-owned PCM audio and YUV video. There, `StartRawRecording()` creates no file. It only opens access to the media streams, and persisting them is your job, for example by transcoding YUV420 video to MP4 with FFmpeg. The deciding factor is whether you want Zoom-hosted files or raw media that the bot owns.